# The dependencies of a Rust MCP client

A chatbot client for the Model Context Protocol (MCP) talks to two parties: an MCP server that offers tools, and a Claude model that decides when to use them. The Rust client in the MCP "Build an MCP client" tutorial (docs version 2026-07-28) shows this split in its `Cargo.toml`:

```toml
[dependencies]
anyhow = "1.0.104"
jsonschema = "0.59"
rmcp = { version = "3.4", features = [
    "client",
    "transport-io",
    "transport-child-process",
], default-features = false }
reqwest = { version = "0.13", features = ["json"] }
serde = { version = "1.0", features = ["derive"] }
serde_json = "1.0.151"
tokio = { version = "1.53", features = ["full"] }
dotenvy = "0.15.7"
```

On the server side, the work falls to `rmcp`, the Rust MCP SDK, developed in the modelcontextprotocol/rust-sdk repository. It supplies the child-process stdio transport through which the client reaches the server. Setting `default-features = false` and listing `client`, `transport-io` and `transport-child-process` enables only the client half of the SDK.

For the model side, the client uses the HTTP crate `reqwest` to call the Anthropic Messages API directly. A Messages API reply is a list of content blocks, and a direct call keeps those blocks verbatim. That matters when a reply includes a signed thinking block, which carries a `signature` field.

The `jsonschema` crate covers tool output. An MCP tool can declare a schema for its structured results, and the client validates each such result against that schema.

Five supporting crates complete the list: `anyhow` 1.0.104, `serde` 1.0 with `derive`, `serde_json` 1.0.151, `tokio` 1.53 with `full`, and `dotenvy` 0.15.7.